**Q: Odd one. IT is migrating Claude Desktop to Claude Enterprise, and I haven't even switched yet, I'm still on our cloud provider. But Claude Code in my terminal suddenly wants me to sign in again. Is something broken?**

Probably not. During that migration, administrators may remove two keys, `forceLoginMethod` and `forceLoginGatewayUrl`, from Claude Code's managed settings so that Code sessions in Claude Enterprise stop going through the organization's Claude apps gateway.

The change isn't limited to the desktop app. Once both keys are gone, Claude Code in a terminal stops using the Claude apps gateway too, and it asks users to sign in again. That reaches everyone on the affected computers, including people like you who keep working with the cloud provider.